**Can I skip the setup step for a Slack channel by attaching a Claude Tag Bundle to it right away? I figured the attach call would register it.**

It won't. Attaching a Bundle never sets a channel up. The order is fixed by how IDs work in the Claude Tag API, the beta API for Claude Enterprise organizations: only channels and workspaces that are set up have an ID, and an attach request needs that ID (`slch_` for a channel, `slws_` for a workspace).

So a channel or workspace that's set up is a prerequisite. Get that done first, find its ID, and then attach the Bundle, the named set of connectors, repositories, plugins, credentials, and domains that Claude should use there.